Legacy ZDR on your Anthropic organization is something to check before accepting the terms to offer zero data retention (ZDR) to end customers, your company's customers, on Amazon Bedrock. If the organization you chose for the setup has Legacy ZDR and also serves end customers on Claude Platform, acceptance switches on ZDR on Claude Platform as well. The effect reaches every workspace without 30-day retention. Separate that Claude Platform traffic first, and accept the terms afterward.